A user message can show up as pending in an interrupt receipt and still never be answered. In the TypeScript Agent SDK this happens with a very early interrupt: the session's first turn hasn't begun, so Claude Code aborts it the moment it begins, and the listed messages belonging to it receive no response. The receipt needs Claude Code v2.1.205 or later, its list is `still_queued`, and the call that produces it is `interrupt()`.